**Q: Someone on a call said "CLI for the control plane, SDK for the data plane" about Claude Managed Agents. What does that mean in practice?**

It's the recommended division of labor between two tools, based on how often each resource changes.

The control plane means agents (persisted, versioned configurations) and environments (templates for provisioning containers). These are relatively static, so you manage them with the `ant` CLI: they live as version-controlled files, and `ant apply` syncs them by hand or from CI.

The data plane means sessions, the stateful interactions with an agent. Sessions are dynamic, so your application drives them through the SDK, calling `sessions.create()` with a stored agent ID.

For example, editing a support agent's system prompt is a file change followed by `ant apply`. Starting a session when a customer opens a ticket is SDK code in your app.